**Single sign-on changes one header when adding a grant credential**

If your self-hosted Claude Managed Agents server uses single sign-on, drop `x-api-key` and authenticate with a bearer token. The other headers are the same as with an API key:

```
Authorization: Bearer <token>
anthropic-version: 2026-10-21
anthropic-beta: managed-agents-2026-04-01,self-hosted-2026-12-01
content-type: application/json
```

The body stays a JSON object holding `display_name` and `auth`, sent to `$ANTHROPIC_BASE_URL/v1/vaults/{vault_id}/credentials`. With `"type": "wag"` inside `auth`, that call creates the `wag` credential that workload authorization grants (beta) use for an agent's MCP server access.